To learn which thinking blocks vanished after a model switch to or from Claude Fable 5.2, you have to ask for a report, because the Claude API drops unreadable blocks without an error. Send the `thinking-binding-controls-2026-08-01` beta header and the response enumerates every dropped block. The list is called `input_transformations`. C# and Go code reads it as `InputTransformations`, while PHP and Java code reads it as `inputTransformations`.